**Briefing: the Zoom plugin's Client View skill**

*What it is.* The GitHub repository anthropics/knowledge-work-plugins contains a partner-built Zoom plugin for Claude, and one of its skills is `zoom-meeting-sdk-web-client-view`. The skill covers Client View, the mode of the Zoom Meeting SDK for Web that shows a full-page meeting through the `ZoomMtg` object.

*How it is configured.* Its front matter carries `user-invocable: false`. The trigger phrases are "meeting sdk client view", "zoommtg", "full page zoom ui", "password" and "preparewebsdk".

*What it says about loading from the CDN.* A page includes five vendor scripts from `https://source.zoom.us/{VERSION}/lib/vendor/`: `react.min.js`, `react-dom.min.js`, `redux.min.js`, `redux-thunk.min.js` and `lodash.min.js`. After those comes the meeting script at `https://source.zoom.us/zoom-meeting-{VERSION}.min.js`, where `{VERSION}` stands for the version in use.

*What it warns about when joining.* The skill's example gives `ZoomMtg.join()` a payload with `signature`, `meetingNumber`, `userName` and `passWord`, plus a `success` callback and an `error` callback. It cautions that passing undefined for some optional fields can cause runtime join errors. The remedy is to add `userEmail`, `tk` and `zak` only when each has a real value:

```javascript
if (userEmail) joinPayload.userEmail = userEmail;
if (tk) joinPayload.tk = tk;
if (zak) joinPayload.zak = zak;

ZoomMtg.join(joinPayload);
```

Here `joinPayload` is the object that already holds the four base values and the two callbacks.